**Questions and answers on the Mintlify connector's abilities and tools**

*What is the Mintlify connector?*
It is an entry in the Claude marketplace that connects Mintlify to Claude. The listing's tagline reads "Search, read, and edit your documentation".

*Why would someone add it to Claude?*
According to its listing, connecting Mintlify lets users maintain accurate, up-to-date documentation while staying inside their conversations with Claude.

*How much of the documentation can Claude search?*
The listing says that Claude can search across every page.

*Is the connector limited to reading?*
It is not. Claude can edit content directly as well as read it, and it can ship changes.

*How many tools does the connector provide, and what are they called?*
There are 15. In the order in which the listing gives them, they are:

1. `checkout`
2. `save`
3. `discard_session`
4. `read`
5. `search`
6. `list_nodes`
7. `get_session_state`
8. `diff`
9. `edit_page`
10. `write_page`
11. `create_node`
12. `update_node`
13. `move_node`
14. `delete_node`
15. `update_config`

*Do the tool names echo the tagline?*
Two verbs from the tagline are tool names in their own right, `search` and `read`. The third verb, edit, appears in the name `edit_page`, which the Mintlify listing places just before `write_page`.